**Sales, marketing and product each describe our competitors differently. I've tuned /competitive-brief in Claude Cowork. Can the others use my version?**

They can, because a customized skill can be shared with teammates. Once you have edited `/competitive-brief`, the competitive analysis skill from the Product Management plugin, it carries three things of yours: the competitor set, the matrix taxonomy (how the comparison is categorized) and the scoring language.

Sharing it means PMs, marketers and sellers all read the market against the same grid. When someone asks "where are we exposed," the discussion begins from one source of truth instead of from three differing descriptions.